A network administrator looks over a research bot's setup and asks why its sandbox may reach any address on the internet. The environment in Anthropic's Chat SDK × Claude Managed Agents quickstart (`anthropics/claude-quickstarts`, `managed-agents/chat-sdk`) uses unrestricted egress, meaning outbound traffic is not limited.

The quickstart's `skill.md` reasons that networking posture follows what is in the sandbox. This sandbox holds no secrets and no shell, since bash is disabled, so a hostile page has nothing to steal or run.

A residual risk remains, and `skill.md` says it is real for any web-researching agent: a fetched URL could encode chat content. For a fork that handles sensitive conversations, the advice is to switch to `limited` networking with an allowlist.